**`BetaManagedAgentsStreamBedrockSessionThreadEvents`**

`BetaManagedAgentsStreamBedrockSessionThreadEvents` is the return type of the Stream Session Thread Events endpoint in the Claude Managed Agents beta on Amazon Bedrock. It represents one server-sent event in a single thread's stream and is a union of 39 event types. Three of its members are `BetaManagedAgentsBedrockUserMessageEvent`, `BetaManagedAgentsBedrockUserInterruptEvent` and `BetaManagedAgentsBedrockUserToolConfirmationEvent`, and there are 36 others.